Olga reviews pull requests for her company's shared Claude Code plugin, and new contributors keep submitting commands. She would like a quick checklist of the errors most worth catching during review.

The command-development skill in the plugin-dev plugin (anthropics/claude-plugins-official) names four common mistakes to avoid in plugin commands. The first is using relative paths instead of `${CLAUDE_PLUGIN_ROOT}`, the environment variable that gives a portable path to the plugin. The second is forgetting to allow required tools, since a bash execution fails without Bash permission in the frontmatter's `allowed-tools` field. The third is not validating inputs, such as acting on an argument like `$1` unchecked. The fourth is hardcoding plugin paths, which breaks on different installations. Olga can read each submitted command against those four items: paths, tool permissions, argument checks and fixed install locations.